**Half the migration done, then a cache miss**

An agent on Claude Platform is asked to update forty files, updates a handful, and reports that it is finished. The developer raises the agent's token allowance in the middle of the next run and finds the cache invalidated. Both effects trace to one setting. An allowance that is too small can push the model to quit early or to deliver a reduced version of the work, and altering it mid-task breaks the cache. The setting is the task budget, the countdown shared by all requests in the loop.